# Should you set `enabled = false` before removing a Claude Tag channel?

The answer is yes in one case, useless in a second and wrong in a third. This guide covers channel removals made with Anthropic's Terraform provider, which calls the Claude Tag API, a beta available only to Claude Enterprise organizations. The `enabled` setting controls whether Claude is on in a Slack channel.

| Situation | Turn Claude off first? |
| --- | --- |
| Claude is on, no restricted compliance configuration | Yes |
| A channel setting stops the API from removing the channel | It doesn't help |
| A restricted compliance configuration applies | No |

**Claude is on.** The API answers the removal with error code `slack_channel_enabled`. Apply `enabled = false`, then remove the channel. Because the value can be inherited, check the effective one: set `include_inherited = true` on the `anthropic_beta_claude_tag_slack_channel` data source and read `settings.enabled`.

**A setting blocks removal.** The response is a `400` that carries no error code. Stop managing the channel in Terraform, then ask an organization owner to remove it in claude.ai.

**Restricted compliance configuration.** Under a configuration such as zero data retention, the API refuses to change a setting, set up a channel or attach a Bundle. It does remove a channel while Claude is on, so leave `enabled` alone.

**A side effect during replacements.** Moving the resource to another Slack channel takes three applies. If the first one sets `enabled = false` so that the old channel can be removed, Claude stays off in the new channel between the second apply and the third, which sets its final `enabled` value.